**Every setting my add-on supplies is being ignored**

Marta maintains a small add-on for Claude Code that supplies a few settings values for her team. One morning none of those values apply, and neither do the ones a colleague's add-on supplies. Her add-on is a Claude Code mod, and it supplies values through a `settings.read` hook, which answers when Claude Code reads settings.

She starts Claude Code with `claude --debug` and searches the debug log for `settings.read`. The line she finds is `settings.read: refused to the engine`. It means Claude Code's own request for settings was refused, so Claude Code discarded the value from every hook and the settings' own values stand. This explains why both mods lost their effect together. It differs from `the answer for <key> is no value the key can hold`, which refuses the value for one named key only.